**Procurement wants to know the minimum CCU commitment for Claude Platform on AWS and how top-ups work. What do I tell them?**

Tell them neither exists. A Claude Consumption Unit (CCU) is the unit in which usage on Claude Platform on AWS is denominated. CCUs aren't prepaid credits, so there is no balance to top up and no CCU commitment to sign for.

Billing runs through AWS Marketplace. Usage is metered hourly and invoiced monthly in arrears, meaning after the usage has occurred, and the charge appears on your AWS bill. For procurement's purposes, the payment follows consumption instead of preceding it.